The Claude Enterprise Admin API lets admins read three pieces of spend information for each member of a Claude Enterprise organization. The first is the member's effective spend limit, the second is where that limit comes from, and the third is the member's spend so far this month.